The `/model <name>` command in Claude Code changes the session's model, but it refuses a model blocked by organization model restrictions, which Claude Enterprise admins set in the claude.ai admin console (Claude Code v2.1.187 or later). The session stays on whatever model it was already using, and the command returns this message:

```
Model '<name>' is restricted by your organization's settings. Run /model to choose a different model.
```